**`CLAUDE.md`: guidelines, not guarantees**

`CLAUDE.md` is the file where you write guidelines for Claude in Claude Code. Claude follows them almost every time, but it is allowed to decide that a guideline doesn't apply. That suits preferences with plenty of exceptions, such as `Prefer named exports`. It doesn't suit rules with zero exceptions, such as `Never read .env`, `Always run the formatter after editing` or `Don't touch the migrations folder`. Move those into a hook, a deny rule or a managed setting, which Claude Code (the harness) applies itself.